The text-block placement of the batching nudge works on Claude Fable 5.1 without the `mid-conversation-system-clear-at-2026-08-21` beta. The nudge is the sentence "First privately list what you need next; then request every item that doesn't depend on another's result in this one response." In this placement it goes inside the user message that carries the tool results, as a text block. Order matters within that message: the `tool_result` blocks come first and the text block follows them.